# Worked example: finding the Claude Code mod that refuses settings

Priya runs three Claude Code mods, which are modules of hooks that Claude Code loads: `first-mod`, which she is writing, a second mod she installed from a marketplace, and a third that her organization deployed. The `settings.read` hook in `first-mod` returns a value that never applies. She starts a session with a log, using `--debug-file <path>` instead of plain `--debug` so that she decides where the file goes:

```bash
claude --debug-file ./mod-debug.log --plugin-dir ./first-mod
```

The log contains `settings.read: refused to the engine`, with a reason in parentheses. That reason isn't anywhere in her code, so she turns off the other mods one at a time.

**Round one.** Priya turns off the marketplace mod. She restarts from her shell with a new log path, followed by the flag the session originally had, and searches the file:

```bash
claude --debug-file ./settings-read-2.log --plugin-dir ./first-mod
grep "refused to the engine" ./settings-read-2.log
```

The line is still there, so she moves to the next mod.

**Round two.** The remaining mod is her organization's, so she asks her administrator to turn it off. She then repeats both commands with another unused path, `./settings-read-3.log`. This time the search returns nothing. The organization's mod was the last one turned off, so it refused the request and stays off.

**The other ending.** Had the line survived round two, no other mod would have been left to try. Priya would then have put the keys her hook returns into a settings file, whose values apply even while the line keeps appearing.